**Verifying a Claude Tag custom connector**

A custom connector links Claude Tag to a service that isn't in the connector list, and verifying it takes a small read against the API. Start a new thread in a channel where the connector applies and ask:

```text
@Claude can you reach api.example.com? Try a GET on /health.
```

Afterward, open the service's own audit log and confirm that the call landed under the service account.